**S256 PKCE in Claude connector authorization**

PKCE is the authorization code protection mechanism that Claude applies to every authorization request for an MCP connector: each request carries a `code_challenge` with `code_challenge_method=S256`. An authorization server that doesn't implement S256 PKCE makes the flow fail at the token endpoint. The MCP authorization spec also requires authorization servers to advertise support, so that spec-compliant clients can verify it before starting the flow:

```
"code_challenge_methods_supported": ["S256"]
```